Priya maintains an internal wiki for a small logistics company, and she is writing a short history of the tools her team used during the summer of 2025. A colleague remembers that Claude Code's strongest model "got an update sometime in August," but nobody can name the release or the date.

The release she is looking for is Claude Code 1.0.69, dated August 5, 2025. Its single change upgraded Opus to version 4.1, so Opus 4.1 arrived in Claude Code with that version. For her timeline, Priya can write: "August 5, 2025: Claude Code 1.0.69 moved Opus to 4.1." If she also wants to record which Claude Code build is on a teammate's machine, that teammate can print the installed version in a terminal:

```
claude --version
```